**Questions and answers on selective testing at Anthropic**

**Where did Anthropic describe its approach?**
Sachin Malhotra covered it in "Agentic coding is straining CI. Here's how we scaled test impact analysis at Anthropic," published September 14, 2026. The article reported 25x growth in continuous integration (CI) job volume over six months and three patches to the test selection service before a sustainable solution.

**Does every test run on every pull request (PR)?**
No. A test selection service picks which tests run on each change. Malhotra attributed the 25x rise to accelerated code writing and PR review together with a 10x growth in tests across the codebase, during which Anthropic added only a nominal number of engineers.

**Why not simply run everything?**
Malhotra grants that this works up to a point, but argues it does not scale: CI gates become increasingly long, expensive and untrustworthy. He also contrasts people and agents. A human can usually tell when a failure is unrelated to their change, whereas agents need more context and direction, and they self-verify and iterate better with a specific set of valid tests.

**Did the service's problems send untested code to production?**
Malhotra said they did not, and that CI still ran on the affected PRs. Daily restarts, the third patch, caused the service to slip gradually behind. When it trailed by more than an hour, as happened several times, the listener (the component that records CI results) missed many of them. The selector, which chooses tests, then relied on stale data. Mostly this meant running tests that were already very flaky or failing across the board.